Carlos supports a studio with Windows workstations, MacBooks, and a few Linux machines, all running Claude Desktop against a cloud provider. Testing the move to Claude Enterprise, he is about to add the new keys to the current user's registry hive on a Windows PC.

That is the wrong place. The migration is driven by the policy or profile that carries the organization's Claude settings, and each platform has one correct location:

- **Windows:** an `HKEY_LOCAL_MACHINE` policy, not `HKEY_CURRENT_USER`.
- **macOS:** a configuration profile.
- **Linux**, where Claude Desktop is in beta: the root-owned file `/etc/claude-desktop/managed-settings.json`, with the keys as JSON. Claude ignores every key in that file if it doesn't meet the ownership and permission rules.

Carlos should change the configuration on a few computers first. Each user's work then migrates when they sign in to Claude Enterprise on the same computer.